**Making a large style guide cacheable as a Claude system prompt (C#)**

Consider an editing assistant whose system prompt is a many-page style guide that accompanies every Claude API request. With the C# SDK, the guide becomes a candidate for prompt caching in two steps. First, put the text in a `TextBlockParam` within a `List<TextBlockParam>` assigned to `System`. Second, set the block's `CacheControl` property to `new CacheControlEphemeral()`.

```csharp
System = new List<TextBlockParam> {
    new() { Text = styleGuide, CacheControl = new CacheControlEphemeral() },
},
```

The variable `styleGuide` is a `string` containing the guide.